A new DevOps hire inherits a Claude Code setup in which four different switches affect how long subagents' prompts stay cached. He set the subagent cache lifetime to one hour in his shell and wants to know whether his choice is the one that counts.

His variable is `CLAUDE_CODE_SUBAGENT_PROMPT_CACHE_TTL` (Claude Code v2.1.242 or later), which picks a prompt cache TTL of `5m` or `1h` for requests outside the main conversation. It takes precedence over the `subagentPromptCacheTtl` setting and over the `ENABLE_PROMPT_CACHING_1H` variable. One variable outranks it: `FORCE_PROMPT_CACHING_5M` overrides it. He prints that variable in the shell he launches from:

```bash
echo $FORCE_PROMPT_CACHING_5M
```

He also looks through the `env` blocks of his settings files. If his `1h` value does apply, the API bills those 1-hour cache writes at a higher rate.